**I always thought that skipping `version` on a Skill would lock us to whatever was current when we first shipped. Isn't that the safe default?**

It works the opposite way. A Claude API request that omits `version` for an Agent Skill uses the latest version, whichever one that is at the time of the request. Nothing is frozen at your ship date.

The risk comes from sharing. Skills uploaded through the Skills API are workspace-scoped, and a new version uploaded by anyone in the workspace immediately changes what your unpinned production agents run. A teammate who uploads an experimental revision on a Friday afternoon has, in effect, deployed it to production. For that reason, pin every production Skill to a specific version, and run the full evaluation suite before you promote a newer one.